**A quick Slack answer counts as legal advice**

A short Slack message telling a product manager whether an idea is a problem may read casually, but Anthropic's product-legal plugin regards such a triage reply as internal legal advice. That position appears in the output rules for a skill that expects most of its answers to be delivered in Slack. The skill is `is-this-a-problem`, published in the claude-for-legal GitHub repository.